Workload Identity Federation and a service account key are different ways for code to authenticate, but they lead to the same kind of identity in a Claude Console organization. In both cases the code acts as an identity that stands for a program, with no person behind the name. That identity is called a service account.